An elevator-maintenance firm runs its own certificate system, and its developer plans to have an intermediate authority there sign the TLS files for a link between Claude Enterprise and a fault-history MCP server. The signing key has to stay off the Docker Compose host.

The MCP tunnel option called "Your own server certificate" fits, since it keeps the certificate authority (CA) key out of the deployment. Its chain is shorter than the developer planned:

1. In the certificate system, create a self-signed root CA that meets all the CA certificate requirements, and save its certificate as `ca.crt`.
2. Issue `tls.crt` and `tls.key` directly from that root, not from an intermediate. The pair must meet all the server certificate requirements.

Dedicate the root to the tunnel. If a CA made for this option is already active on the tunnel, use its `ca.crt` and don't create another.